**New sessions starting in the wrong project from agent view**

A task dispatched from Claude Code's agent view could start in an unexpected project before v2.1.225, simply because the mouse pointer had passed over a row belonging to a different directory. After that release, when the list was grouped by directory, a hover produced only a highlight. An arrow-key selection or a click on a row still redirected where the next session began, a setting called the dispatch target. Agent view is the research-preview screen for background sessions that `claude agents` opens.